**Q: Need to see how our messaging stacks up against rivals. Does the Marketing plugin for Claude do that?**

A: The command for this is /competitive-brief. As part of Claude's Marketing plugin, it researches competitors and then generates a comparison of positioning and messaging. That comparison includes content gaps, opportunities and threats. The plugin's listing on claude.com gives building sales battlecards, which are competitor reference sheets for sales teams, as one intended use and finding positioning gaps as another. If your question is about search performance in particular, the plugin's /seo-audit command includes its own competitor comparison as part of an SEO audit.